**What the thinking default gives you**

Thinking, left at its default in the Claude API, works quietly. A model such as Claude Opus 5.6 reasons before answering whenever the request calls for it, and the text of that reasoning is omitted from the response. This default is the right one to keep under two conditions: the application shows its users only the answers, and the quality and cost of those answers already meet the application's needs.